Picture a router that sends the early turns of a chat to one Claude model and later turns of that same chat to a cheaper one. At the handover the prompt cache starts cold. If the second model cannot read the thinking blocks that the first produced, it proceeds without that reasoning too. Every design that moves one conversation across models pays this way. Making the change at a conversation boundary avoids both penalties, which are the costs of a mid-conversation model switch.